# Practice Exercises: Finishing Enterprise Frontier Safeguards Setup on Claude Platform

Assume that Anthropic has approved your company's application for Enterprise Frontier Safeguards (EFS), which is in beta. The data retention exemption mentioned below lets an eligible internal use organization that already has Legacy zero data retention (Legacy ZDR) use supported Covered Models, the models that require data retention, under Legacy ZDR.

**1. Name the path to the setup prompts.**
In the Verification Portal at portal.anthropic.com, choose **Enterprise Frontier Safeguards** under **Programs**, then click the setup button displayed there, such as **Finish setup**.

**2. A colleague suggests marking a staff-only organization Customer use in case plans change. Respond.**
Decline. The use question must be answered by real use, and the company can't undo **Customer use** itself. The prompts also ask whether each organization processes PHI (protected health information).

**3. The prompts arrive at the terms. What are the possible endings?**
Stop there and follow the decision made earlier. One ending accepts the EFS terms, which the company can't reverse on its own. The other finishes without the terms and yields only the exemption.

**4. You chose the exemption only, but Finish without terms isn't shown. What now?**
Click **Cancel**. It's the fallback for **Finish without terms**, and either button keeps each organization's marked use.

**5. Show that the exemption works.**
From a Legacy ZDR workspace in an internal use organization, send a request to a supported Covered Model. It succeeds when the exemption applies and fails with a data retention error when it doesn't. Pick the model carefully, since one that the exemption doesn't support produces the same failure.